**`default_installation_preference` on a plugin marketplace**

`default_installation_preference` is the fallback installation setting of an organization-owned marketplace in the Plugins API for Claude Enterprise. Any plugin in that marketplace that lacks an organization-wide setting of its own reports this value as its `organization_installation_preference`, and so do plugins that arrive afterward. You can set the default on a marketplace whose source is `manual` and on one synchronized from a repository. Trying to set it on a member's personal marketplace fails with `403`.